**Which classified workers need a hiring review**

Of the confirmed outcomes, only the W-2 employee goes to `/employment-legal:hiring-review`, where the offer letter, restrictive covenants and jurisdiction-specific requirements are examined. Independent contractors skip the offer letter review, but their written agreement should contain terms supporting contractor status before work begins. Engagements run through a staffing agency or vendor also skip hiring review, and the worker agreement is handled in coordination with that entity. This routing is laid out in the Next steps part of the worker-classification skill's output in Anthropic's claude-for-legal repository.